**Marketing legal review at Anthropic: the workload and the Claude Tag channel**

Nothing that Anthropic's marketing team produces goes public until the legal team has looked at it. Each blog, landing page, email or other piece of collateral passes through legal review before release. The load is uneven: in the days leading up to a product launch, marketers can queue dozens of different assets on a tight deadline, and these arrive on top of everything already flowing through the review queue.

That regular queue is varied in size and shape. Anthropic's post "How Anthropic employees use Claude Tag," dated August 28, 2026, describes a range that starts at one-paragraph social copy and extends to 2,500-word blog drafts. Planning documents with a dozen-plus tabs come through as well, along with email series that have multiple variants across multiple touchpoints.

Molly Villagra, a product counsel on the legal team, responded by creating a dedicated Slack channel in which Claude Tag examines every marketing asset first. Claude Tag is the product that brings Claude into chat tools like Slack, where people tag @Claude in a thread as they would a colleague. Villagra has no engineering background, and she set up the specific rules and instructions that Claude follows in the channel. A marketer who wants a review posts a link to the document there.

The post reported that this arrangement compressed marketing legal review turnaround from a day (or longer) to 30 minutes per asset. It also cautioned that its turnaround times reflect individual employees' experiences with specific tasks, and that results vary with the task, the tools connected and how Claude Tag is set up.